A project plan for a law firm's contract summarizer puts "set up our own encryption key" as a blocker ahead of "get records of Anthropic staff views." The developer would like to drop the dependency and ship sooner.

The dependency can go. Access Transparency, which logs human access by Anthropic personnel to the Compliance API Activity Feed, does not require customer-managed encryption keys (CMEK). The two are related in one direction: attaching a customer-managed key can turn Access Transparency on.

If the firm adopts CMEK later, it should watch for a second event type. When content is preserved for safety reasons outside the customer's key, a separate `cmek_preserve` event is emitted on the same feed. It carries the same fields as `anthropic_access`, apart from the type, so one parser handles both.